Protected health information (PHI) must stay out of traffic that uses Enterprise Frontier Safeguards (EFS, beta) on Claude models on Google Cloud (Google managed). The prohibition holds even for a company that has a Business Associate Agreement (BAA) with its cloud provider. A separate limit concerns a BAA with Anthropic: when a company has one, EFS is not currently available for its organization on this platform.